The cloud administrator for a karaoke booking app wrote a single rule against long-lived keys for Claude on AWS. She now has two worries: whether the rule leaves a gap, and why colleagues can still create such keys.

These keys are long-term bearer tokens, which AWS calls Amazon Bedrock API keys. One token is accepted by both Amazon Bedrock endpoints, and the endpoints are governed separately in IAM. On `bedrock-mantle`, the action is `bedrock-mantle:CallWithBearerToken` and the condition key is `bedrock-mantle:bearerTokenType`. On `bedrock-runtime`, they are `bedrock:CallWithBearerToken` and `bedrock:bearerTokenType`. Her policy needs two Deny statements, one per endpoint, each with `Resource` set to `*` and a `StringEquals` test for `LONG_TERM`.

Continued key creation is expected. Such a policy prevents long-term tokens from being used and does not stop anyone from generating them. The Amazon Bedrock User Guide has policies that control generation.